**Foreign organizations fail, foreign activity types do not**

Two kinds of extra rows can end up in a file of events you want to verify against the beta Access Transparency transparency log. Activities of unrelated types are passed over harmlessly. Access Transparency events that belong to a different organization cause exit status `1`, since their `organization_uuid` is not the UUID under test. For a parent organization whose export covers three children, that means three files and three invocations of `axt-verify events FILE`, each with that child's UUID in `--org`.